Priya, a protein scientist, was asked in a lab meeting which stability runs supported a claim on a slide. She had written the summary weeks earlier and could no longer trace it to the experiments behind it. Her team records its work in Benchling.

The Benchling integration for Claude, also called the Benchling connector, fits this problem. It connects Claude to data on the Benchling R&D platform, so Priya can ask a question and receive a clear summary. That summary carries links back to the source experiments, notebooks and structured records, which lets her open the entry behind a statement. Her existing Benchling access permissions stay in force while she uses it. It is available to Benchling customers whose tenant has Benchling AI (Deep Research) and Benchling remote MCP enabled and who have API access (V3 APIs, including the AI Agents endpoint).